**The MCP server in my Claude Code plugin uses `headersHelper`, and I referenced a `${user_config.*}` option in that command. It's refused. How do I get the option's value into the headers?**

A `headersHelper` command is passed to a shell, so Claude Code won't substitute a plugin option into it. The message looks like this:

```text
headersHelper for MCP server 'internal-api' references ${user_config.*}. The substituted value would be passed to a shell; read the value inside the helper script instead (e.g. from an env var set in the server's "env" block).
```

You have two fixes. Put `${user_config.KEY}` in the MCP server's `headers` field, which no shell parses. Or keep the helper script and have it read the value itself, for instance from an environment variable that you set in the server's `"env"` block.